**Q: The examples I've seen all start with `mcp-inspector`, but my shell doesn't have that command. Do I have to install it globally before I can use the MCP Inspector CLI?**

No, a global install is optional. `mcp-inspector` is the name of the installed binary for the MCP Inspector, the tool for testing Model Context Protocol servers. Without a global install, put `npx @modelcontextprotocol/inspector` where the binary name would go and leave the rest of the command unchanged. These two lines make the same request:

```bash
# Installed binary
mcp-inspector --cli node build/index.js --method tools/list

# No global install
npx @modelcontextprotocol/inspector --cli node build/index.js --method tools/list
```

In both forms, `--cli` selects the CLI client and `--method` names the one request to send.